**Scenario: a scheduling company adds Claude sign-in and traces its MCP server**

A small company sells scheduling software. It has a website, and it runs an MCP server whose tools its Messages API requests use. Two items are on its list.

**Item one: fewer new passwords for users**

Signing in with Claude launched in beta on December 16, 2026. It allowed users to sign up or sign in with their Claude account from a connector, an app, or a website, so the company's website qualifies.

The developer had set aside time for an access request, but none was needed. As of that date the steps were:

1. Create the sign-in app in the Claude Console.
2. Test it with up to 10 test users. The company has 14 volunteers, so at least four of them are left out of this stage.
3. Publish the app for review.

**Item two: finding slow tool calls**

Bookings sometimes lag, and the developer wants to see what the Claude API sent to the MCP server. API tracing, which exports spans for Claude API work, added this coverage on December 15, 2026. Every request and every notification that the API sends to an MCP server got its own MCP client span. Examples are `initialize`, `tools/list`, and `tools/call`.

The server receives a `traceparent` that references that span, so the developer logs it and matches a server-side entry to the `tools/call` span in the trace. If the company later moves the workflow to Claude Managed Agents, the approach carries over, because MCP client spans were released for Managed Agents sessions as well as for the Messages API.